**If my team uses Grafana instead of Datadog, how many of the On-Call Kit's skill files do I have to edit?**

None of them. In Anthropic's On-Call Kit (GitHub repository anthropics/oncall-kit), skills, the markdown instruction files that tell Claude how to do one job, never mention a vendor. They refer to capabilities, such as the metrics source or the pager. A single file, `STACK.md`, serves as the map from capability to connection, binding each capability to the tool your channel has actually connected. It is the only file in the kit that names vendors, so a swap of tools shows up there and nowhere in the skills. The kit is a reference implementation and is not maintained.